**Q: I'm about to write a new tool class for the Computer-Use Demo in anthropics/claude-quickstarts. What Python style am I expected to follow, and how should the tool report a failure?**

For failures, use the project's custom `ToolError`, which the repository's CLAUDE.md development guide designates for tool errors. The guide sets four more style rules for the Computer-Use Demo. Functions and variables are named in snake_case, while classes use PascalCase. Imports are sorted with isort, using combine-as-imports. All parameters and all return values get type annotations. For classes, the guide calls for dataclasses and abstract base classes. Your new tool would therefore have a PascalCase name, snake_case methods and fully annotated signatures.